**I need to run setup code exactly once per response and cleanup exactly once, with cheap work in between. Which Claude stream events are safe to hang those on?**

Use `message_start` for setup and `message_stop` for cleanup. In a Claude Messages stream, `message_start` holds the message metadata and fires a single time at the beginning. `message_stop` means the message is complete and fires a single time at the end. `content_block_delta` is the frequent one, arriving for each token or chunk of content, so the cheap work goes there.

```typescript
for await (const event of stream) { // stream from client.messages.stream(...)
  switch (event.type) {
    case "message_start":
      console.log("begin");
      break;
    case "content_block_delta":
      if (event.delta.type === "text_delta") process.stdout.write(event.delta.text);
      break;
    case "message_stop":
      console.log("\ndone");
      break;
  }
}
```

An interrupted stream can leave you with incomplete content, so handle that case as well.